**Connectors** is the part of a Claude plugin's page that lists the plugin's bundled MCP connectors, which give Claude access to an external tool or data source. In claude.ai or the Claude desktop app, you can find a connector there and disconnect it, and the plugin stays installed. The plugin's skills still load afterward, but a skill that uses that connector's service can't reach the service until the connector shows **Connected**.